**Q: Our designer hands me mockups, and describing every layout detail in words takes forever. Can Claude Code actually look at pictures, and what is that good for?**

Yes. Claude Code analyzes diagrams, screenshots, mockups and other images, and one conversation can hold several of them. Images pay off whenever a text description would be unclear or cumbersome. With a mockup attached, you might ask:

```text
Generate CSS to match this design mockup
```

```text
What HTML structure would recreate this component?
```

Images also supply context for other work. Share an error screenshot with "Here's a screenshot of the error. What's causing it?", or a picture of your database schema and ask how to modify it for a new feature.